`visitor-company-brief` (Visitor Company Brief) is one of the six skills in the Leadfeeder plugin for Claude. It produces a deep, structured brief on a single named company from Leadfeeder. The brief covers firmographics (descriptive facts about the company), engagement history, contacts on file, recent intent signals and a recommended next move. It serves for researching a company that visited the user's website.